A small publishing company has a program that exposes document tools, and Amara is writing the command-line app that should use them. Her first draft scatters connection handling through the app's main logic, so every new feature touches the same plumbing.

When that tool-providing program is a Model Context Protocol (MCP) server, the piece Amara needs is an MCP client. The client is what allows an application to communicate with an MCP server and access its functionality. It sits between her application code and the server as a bridge, so the app does not have to deal with low-level connection details directly. In the Claude Academy course on Claude with Google Cloud's Vertex AI, the CLI code of the Python example works this way: it asks the client to list the server's tools or to call one, and the client talks to the server.